**`GET /limits` and `GET /limits/recordCount` in Salesforce**

`GET /limits` is a Salesforce REST API endpoint, under `/services/data/vXX.0/`, that reports an org's limits. Examples named in the Salesforce reference of Anthropic's claude-tag-plugins repository are `DailyApiRequests`, `DataStorageMB` and `DailyBulkApiBatches`, and each limit comes with a `Max` value and a `Remaining` value. A related path, `GET /limits/recordCount`, gives record counts that are approximate. Its `sObjects` parameter takes the API names of the objects to count, separated by commas.

```
GET /services/data/v66.0/limits
GET /services/data/v66.0/limits/recordCount?sObjects=Account,Opportunity
```